**Q: Everyone online says to just delete the Wef folder on Windows when an Office add-in is stale. It's only cache, so no harm for Claude for Office users?**

It is more than cache, and on Windows that wipe is destructive. The Claude for Office add-in's chat history, skills, MCP registrations and memory live inside the same tree, at `%LOCALAPPDATA%\Microsoft\Office\16.0\Wef\webview2\…`. Deleting the `Wef` folder removes the user's conversations along with the manifest cache, and Anthropic cannot restore them. The `debug` command of the claude-for-msft-365-install plugin says that if anyone is about to wipe the folder, you should run the plugin's `:export-data` command first.